Reading a transcript from a smart-thermostat support agent, an engineer suspects that the key for the device-cloud API has been exposed. She deletes the stored copy the agent uses and wonders whether the incident is closed.

It is not. When a key used by a Claude Managed Agents (beta) agent might be exposed, rotate it at the service that issued it, here the device-cloud provider.

Archiving or deleting the vault (where the agent's credentials are kept) or the individual credential is useful, because it withdraws the secret from running sessions with no restart. It has three limits. The removal can take effect after a delay. Any token the agent already obtained with that secret stays in the sandbox. The sessions also keep running, so she should send `user.interrupt` to each of them.